Boat insurance is not among Acme's products, which are car, electric car and two-wheeler insurance. If a customer of Anthropic's Python support chatbot example for the Claude API asks about insuring a boat, the prompt calls for a polite statement that Acme doesn't provide that service, with information given only about listed insurance types. Two instructions require this handling: guardrails 1 and 2 in the rule string `ADDITIONAL_GUARDRAILS`.